**Our usage report on Claude Platform on AWS lists only some of our workspaces. Where are the rest?**

They're most likely in another AWS region. On Claude Platform on AWS, a request to the Usage and Cost Analytics API (beta) covers only the workspaces in the region of the endpoint you called. To see your whole organization, call each region's endpoint.

Both the usage endpoint and the cost endpoint are available there. Send every one of those regional requests to the Claude Platform on AWS base URL with that platform's authentication, since an Admin API key isn't what these requests use. Authorization comes from AWS IAM, through the `ListAccountUsage` and `ListAccountCost` actions.